**Review notes on a fork of the Claude for commerce shopping agent**

A team forked the shopping agent from the open-source Claude for commerce blueprint and proposed four changes. Each departs from the reference design.

**1. A new backend method that submits the order.** The reference agent reaches the store through a single backend interface covering catalog, cart, preferences, order, policy, and fulfillment services. Placing orders and moving money are absent from every method on it. The new method would remove that property.

**2. Cart writes that accept any well-formed product ID.** In the reference, an ID is valid for the cart only if a catalog or order tool returned it in the current session. The same grounding applies to what the agent says: products, prices, availability, and store terms come solely from tool results in the conversation.

**3. Grounding rules moved into a skill.** Skills load on demand, and the shopping agent has five: search and discovery, purchase research, planning toward a goal, customer care, and memory and personalization. A rule that applies on most turns belongs in the system prompt, which is where the reference keeps grounding, presentation, and cart and checkout semantics.

**4. Order status written out as plain text.** The reference renders order status as a UI component in the conversation, as it does products, comparisons, plans, and the cart. Questions about orders, delivery, returns, and policy draw on your order and policy systems.

The fork left memory unchanged: whatever a customer asks the agent to remember is applied in later sessions.